**Decision guide: four forks in preparing an alts brief**

The alts-brief skill in Anthropic's Claude for Financial Advisors plugin directs Claude through a brief on a client's alternative investments. At four points the right move depends on a condition. A "read" here means a data pull from a platform.

**Did an alts platform return zero positions?**
The client may hold nothing there, or the advisor may lack entitlement to view that book. Claude is told to leave the cause open. If the advisor expected positions, it suggests confirming entitlements.

**Did iCapital supply only an internal product id?**
- Addepar is connected: take the fund name, strategy and vintage year that Addepar returns, and credit them to Addepar.
- Addepar is not connected: the identifier becomes the row label, the brief says the name isn't available, and Claude offers to accept it from the advisor or from an uploaded statement.

**Has the advisor said whether the firm counts unfunded commitment toward the alternatives target?**
Unfunded commitment is money pledged to a fund but not yet called, and including it materially changes the comparison with the target.
- Either way, the brief states its basis: net asset value (NAV) alone, or NAV plus unfunded.
- The advisor hasn't said: Claude asks in the brief's close which treatment the firm uses.

**Did a read return a link to its platform's own disclaimer or terms page?**
- Yes: the link goes, whole, into that platform's entry in the Sources line, the line above the position table that lists each platform read.
- No: the brief says nothing about that platform's disclaimer.

Wording attached to a figure is a separate matter. An as-of date, an "estimate" or "approximately", or the platform's name for a metric is a qualifier, not a disclaimer, and it remains with its figure.